**A recurring code check and a file for a remote session**

Fatima, a backend developer, sets a calendar reminder each Monday to open Claude Desktop and ask for a dependency review. She also works on a remote server over SSH and pastes log contents into the message box piece by piece. Her company uses a third-party (3P) deployment.

Claude Desktop v1.44121.1 (2026-09-02) added a feature for each habit in 3P deployments. Local scheduled tasks came to the Code tab, matching what Cowork already offered. They include the Scheduled page and this command:

```
/schedule
```

Fatima uses it to set up the review as a scheduled task in place of the reminder. The same release added the ability to attach files in SSH Code sessions, so she can attach the log file instead of pasting it.